**I just ran the setup to link my cloud account, and the Verification Portal says “Couldn’t verify access”. Did I break something?**

Probably not. When you link an AWS account, a Google Cloud project or an Azure subscription in Anthropic's Verification Portal, your cloud may need about a minute before the setup you ran takes effect. Give it that minute, then click **Try again**.

A second failure calls for a closer look. The portal prints a list of likely causes beneath the error message, so go through those one at a time. If you want to compare what you did against the steps you were given, **Back to instructions** brings the setup up again.